**Which SDK method reconfigures the tools on a Claude Managed Agents session that's already been created? I keep looking for something like `tools.set()`.**

The method is `sessions.update()`, which in the Python SDK is `client.beta.sessions.update()`. Pass the session's ID, then put `tools`, `mcp_servers` or both inside the `agent` argument:

```python
client.beta.sessions.update(
    session.id,
    agent={"tools": new_tools, "mcp_servers": new_servers},
)
```

Here `new_tools` and `new_servers` are lists that you build yourself. Two conditions apply. The session's status has to be `idle`, so interrupt it first if it is running. Each array you send also replaces the session's current array completely, so it must contain everything the session should keep. That includes the toolset's `default_config` and `configs` and each custom tool's `permission_policy`.